**My research agent on Claude Opus 4.8 often reasons its way to an answer instead of calling tools. Is that a bug, and is there a setting that changes it?**

It's a tendency of the model: Claude Opus 4.8 favors reasoning over tool calls, and in most cases that yields better results.

If you want more tool calls, the effort parameter is a useful lever. Effort trades intelligence against token spend, and raising it increases how much Claude Opus 4.8 uses tools, especially in knowledge work. The `high` and `xhigh` levels show substantially more tool usage in agentic search and in coding, so try one of those if your agent currently runs lower.